The **More actions** menu (three dots) for a workspace in the Claude Console contains **Edit details**, which modifies the name or color of a Claude Platform workspace. Select the workspace from the list, open the menu, choose **Edit details**, update the name or color, and save. The default workspace, which every organization has, cannot be renamed, archived, or deleted.